`ServiceAccountWorkspaceMember` is the object returned by the Claude API's Create Service Account Workspace Member endpoint (`POST /v1/organizations/workspaces/{workspace_id}/service_accounts`), which adds a service account to a workspace. In the example 200 response below, `implicit` is a boolean and `type` is `"service_account_workspace_member"`.

```json
{
  "created_by_actor_id": "created_by_actor_id",
  "implicit": true,
  "service_account_id": "service_account_id",
  "type": "service_account_workspace_member",
  "workspace_id": "workspace_id",
  "workspace_role": "workspace_admin"
}
```